To get the Zoom Cobrowse SDK onto the page a customer sees, the co-browsing guide in the Zoom plugin for Claude (anthropics/knowledge-work-plugins) uses a small loader function that adds a script to the document. The script is fetched from `https://us01-zcb.zoom.us/static/resource/sdk/${ZOOM_SDK_KEY}/js/2.13.2`, where `${ZOOM_SDK_KEY}` stands for the developer's SDK key. The loader is invoked with these arguments:

```javascript
(window, document, "script", "ZoomCobrowseSDK")
```

Its last argument is the name of the global that the rest of the page's code then calls, `ZoomCobrowseSDK`.